A Rust handler that receives Claude Managed Agents (beta) webhooks needs to hold on to the request body in the form it was received. A version that has been parsed and written out again is not the raw body. The raw body is what the SDK's signature and timestamp check, `client.beta().webhooks().verify`, takes as its first argument, with the headers as the second.

```rust
let event = client.beta().webhooks().verify(&raw_body, &headers)?;
```